**Q: My understanding is that Caylent's ACE people work inside the client's organization and build things there. Have I got that right?**

Yes, that matches how Anthropic's case study on Caylent describes it. ACE stands for Anthropic Consulting and Engineering, a practice that the cloud consultancy Caylent launched in April 2026. It uses forward-deployed teams, meaning teams that embed inside customer organizations. Their job there is to build two kinds of things: integrations and internal capabilities. The stated purpose of both is to make AI adoption stick at the customer. Every stage of such an engagement runs on Claude Code.